Non-lawyers who need a licensed legal professional to confirm an IP filing are pointed to a regulator's referral service, described as the fastest starting point. The Law Society covers Scotland, Northern Ireland, Ireland, Canada and Australia, the SRA or Bar Standards Board covers England & Wales, and the state bar covers the US, with the local equivalent applying anywhere else. This pointer appears in the consequential-action gate, the confirmation step before recording a filing, in the ip-legal portfolio skill of Anthropic's claude-for-legal repository.